Two partners in a tattoo shop disagree about what would make them give up on an automated posting tool. One says ugly graphics; the other says captions that don't sound like them. The gotchas file for the social-content-engine skill, in Anthropic's small-business plugin, sides with the second partner. It names voice fidelity, meaning how closely a caption matches the owner's own way of speaking, as the skill's stated adoption barrier. According to the file, owners do not abandon the skill because the graphics are wrong; they abandon it because the caption sounds like a brand account and not like them. The plugin keeps a shared voice profile for this reason, so that a correction the owner makes once holds across every skill.